**Pull request review: shared headers for a Claude Tag API shell script**

The change adds a Bash array of cURL arguments for the Claude Tag API, the beta API that Claude Enterprise organizations use to manage Claude Tag in Slack.

```bash
HEADERS=(
  -H "x-api-key: $ANTHROPIC_API_KEY"
  -H "anthropic-version: 2026-10-21"
  -H "anthropic-workspace-id: $WORKSPACE_ID"
)
```

**Blocking: the beta header is missing.** With this array every call comes back `404`, and it will look as if the endpoints don't exist. Add `anthropic-beta`.

**Please remove `anthropic-workspace-id`.** The API ignores it. Claude Tag is a claude.ai product, separate from the Claude Console and from Claude Platform organizations, workspaces, and API usage, and none of its resources belongs to a Claude Platform workspace. Keeping the line suggests a workspace restriction that doesn't exist.

**Handle JSON bodies.** Requests that send JSON also need `content-type`.

Suggested replacement:

```bash
HEADERS=(
  -H "x-api-key: $ANTHROPIC_API_KEY"
  -H "anthropic-version: 2026-10-21"
  -H "anthropic-beta: experimental-claude-tag-2026-10-21"
)
JSON_HEADERS=("${HEADERS[@]}" -H "content-type: application/json")
```

**Optional: drop the manual headers altogether.** The `ant` CLI offers these endpoints under `ant beta:organization:claude-tag` and supplies `anthropic-version` and `anthropic-beta` itself. The SDK does the same if this script is ever rewritten. The entry point is `client.beta.organization.claude_tag` in Python, `client.beta.organization.claudeTag` in TypeScript, `client.Beta.Organization.ClaudeTag` in C# and Go, `client.beta().organization().claudeTag()` in Java, `$client->beta->organization->claudeTag` in PHP, and `client.beta().organization().claude_tag()` in Rust.